**A reviewer that applies its own fixes**

*We want a bot that reads a repository, finds problems and actually changes the code. Today Claude only gives us suggestions in chat. Which Claude Platform feature fits?*

Use the text editor tool, which lets Claude work directly with your code base by viewing and modifying text files. Two products suit it well. One is a code review system, where Claude reviews code and makes improvements. The other is a debugging assistant, where Claude helps diagnose and fix issues.

You provide the tool, named `str_replace_based_edit_tool`, through the Messages API, and your application executes Claude's commands in your environment. Back up files before edits, and verify each change afterward by running tests or checking that the code still works.